**Decision guide: paste the link, run a search, or leave web search off on a free Claude account?**

Free Claude accounts have usage limits that reset every five hours. Two web features draw on those limits. Web search finds current information on the internet. Web fetch, which works when "Web search" is toggled on, retrieves the content of a specific URL that you supply so that Claude can analyze the whole page.

**Do you need a full analysis of one particular page?** Web fetch fits this need, because Claude gets the complete text of the article, blog post or other page. The cost grows with length. A direct link to a long article or document, paired with a request to analyze or summarize it, pulls the entire piece into Claude's context window, the text Claude works with in the conversation. That can take up a significant share of a free account's limit. Summarizing a 10,000-word article, for instance, occupies substantially more of the context window than an ordinary web search query does.

**Would the key points be enough?** Settle this before you paste the URL of a long piece, since the link brings in all of it.

**Is up-to-date information essential to the question?** Those are the queries worth spending web search on.

**Does the conversation need nothing current?** Toggle web search off to conserve usage, and turn it on again when a question calls for fresh information.